# Briefing: plugin commands that run shell steps

The plugin-features reference in the command-development skill of Anthropic's plugin-dev plugin lists five patterns for Claude Code plugin commands: configuration-based commands, template-based generation, multi-script workflows, environment-aware commands and plugin data management. This briefing covers two of them, along with hooks and paths with spaces. Bash execution is written as `!` plus a command in backticks, and `${CLAUDE_PLUGIN_ROOT}` stands for the plugin directory's absolute path.

**Chaining scripts.** For complex plugin workflows with multiple steps, the reference recommends orchestrating several plugin scripts and then reviewing what they output.

```markdown
---
description: Complete build and test workflow
allowed-tools: Bash(*)
---

Build: !`bash ${CLAUDE_PLUGIN_ROOT}/scripts/build.sh`
Validate: !`bash ${CLAUDE_PLUGIN_ROOT}/scripts/validate.sh`
Test: !`bash ${CLAUDE_PLUGIN_ROOT}/scripts/test.sh`
```

The command goes on to request a report of build status, validation results, test results and recommended next steps.

**Keeping data.** Commands that need persistent data storage can write to a folder within the plugin. The example, with `allowed-tools: Bash(*), Read, Write`, creates a cache directory and records the run date:

```markdown
!`mkdir -p ${CLAUDE_PLUGIN_ROOT}/cache && date > ${CLAUDE_PLUGIN_ROOT}/cache/last-run.txt`
```

**Setting off hooks.** Plugin hooks run automatically when events occur, so a command can prepare state for them. One example allows `Bash(git:*)`, runs `git add $1` and `git commit -m "$2"`, and notes that the commit triggers the plugin's pre-commit hook for validation. The reference advises writing such hook interactions into the command.

**Spaces in paths.** The reference states that these need no special quoting, because bash commands handle spaces automatically and `@` file references accept them.